**Q: One of our workers died holding a job. Can the self-hosted Managed Agents poller pick it up again? Also, can it exit when there's nothing left to do?**

Yes to both, through arguments of the Python poller `client.beta.environments.work.poller(...)`.

- `reclaim_older_than_ms` re-claims work items that are leased to a dead worker, which covers your crashed process.
- `drain` stops the poller once the queue is empty. Pass `drain=True` for a run that clears the backlog and then exits.
- `block_ms` is the related blocking setting. It accepts values from 1 to 999, or `None` for non-blocking polling, so 1000 and above are out of range.

A webhook-triggered drain, for example, combines `block_ms=None`, `reclaim_older_than_ms=2000` and `drain=True`. The Go SDK names the same options `BlockMs`, `ReclaimOlderThanMs` and `Drain`.